The IT manager of a design agency gets a message from the owner: which outside apps have staff authorized, and is anything alarming happening right now? He is not a query-language specialist and would prefer to ask in ordinary sentences.

Reco's MCP server, listed as a connector in the Claude marketplace, supports that. Reco's listing says that the server connects Claude directly to the customer's Reco tenant, so a user can query live security data in plain language. It names five kinds of data: threat alerts, posture issues, identities, OAuth grants and discovered agents. For the owner's first question, OAuth grants are the relevant category, since they are the authorizations given to apps. Threat alerts cover the second. The manager types each question to Claude as he would say it aloud, and the data being queried is live.